**CreateDeployment response fields (Claude Managed Agents)**

The CreateDeployment response in Claude Managed Agents (beta, header `managed-agents-2026-04-01`) includes `status`, `paused_reason` and `schedule.upcoming_runs_at`. A deployment fires sessions on a cron schedule, and `upcoming_runs_at`, nested under `schedule`, lists its next fire times. In the Python and TypeScript SDKs, this response comes back from `client.beta.deployments.create`.